**Q: Users keep mistyping arguments to my slash command. Best way to handle it?**

Anticipate the mistakes. The command-development skill in plugin-dev (anthropics/claude-plugins-official) shows a "Forgiving command" in its marketplace-considerations reference. It inspects `$1`, the first positional argument, for common typos:

```bash
if [ "$1" = "hlep" ] || [ "$1" = "hepl" ]; then
```

On a match, it asks "Did you mean: help?", displays help instead and exits. A second check handles arguments that match none of the valid options (the placeholders `valid-option1` and `valid-option2`). In that case the example reports "Unknown option: $1", lists the valid options with one marked "(most similar)", points to `/command help` for all options (`/command` being the placeholder name) and exits.